Three confirmations stand between a drafted clinic letter and the client: review, clean copy and a proper sign-off. Review means the draft has gone through the clinic's supervision protocol, whether queue, flag or lighter-touch. Clean copy means no `[AI-ASSISTED DRAFT]` label and no `[VERIFY]` or `[FACT NEEDED]` tag remains in what the client will read. A proper sign-off follows the jurisdiction's student practice rule for correspondence signed by a law student. This pre-send list comes from the client-letter skill in the legal-clinic plugin of Anthropic's claude-for-legal repository.